# Smoke-test plan for two monitoring hooks in the Claude Agent SDK

Logging hooks (callbacks that the Claude Agent SDK runs on agent events) return an empty object `{}`, so the way to prove they work is to trigger the event and look for their output. This plan covers a subagent tracker and a webhook notifier, both callbacks you define. The tracker prints `[SUBAGENT] Completed:` with the subagent's ID and transcript path. The notifier POSTs a tool name and timestamp to a URL.

**Setup.** Register both. Neither entry has a matcher, the optional filter pattern.

```typescript
const options = {
  hooks: {
    SubagentStop: [{ hooks: [subagentTracker] }],
    PostToolUse: [{ hooks: [webhookNotifier] }]
  }
};
```

In Python, the tracker's registration is `ClaudeAgentOptions(hooks={"SubagentStop": [HookMatcher(hooks=[subagent_tracker])]})`.

**Test A: subagent tracker.**
- Action: tell the agent to delegate something small to a subagent. Listing the current directory's files is enough.
- Timing: `SubagentStop` fires when the subagent finishes, so wait for that point.
- Pass: the `[SUBAGENT] Completed:` lines appear, showing the ID and the transcript path.

**Test B: webhook notifier.**
- Preparation: confirm that the callback sits under `PostToolUse`, and change the webhook URL to an endpoint whose traffic you can watch.
- Action: send a prompt that leads the agent to use a tool.
- Pass: the endpoint receives a POST that carries the tool's name and a timestamp.

If either test fails, check the spelling of the event name first, because event names are case-sensitive.